**Answering a disputed chargeback**

A department head at a Claude Enterprise company questioned her monthly charge for claude.ai work. The charge came from a beta Usage and Cost Analytics API report grouped by project tag, a label such as `cost_code` = `CC-4410` that is placed on a project. The row for her project contained this cost object:

```json
"cost": {
  "currency": "USD",
  "amount": "86400.000000",
  "list_amount": "96000.000000",
  "requests": 3120
}
```

**"This says 86,400. Why was I billed 864?"** Both figures are decimal strings in cents. `"86400.000000"` equals $864.00 USD, and `"96000.000000"` equals $960.00 USD.

**"Then which one do I owe, $864 or $960?"** The charge is $864. `amount` is the cost once discounts are applied and before any credits are, and it is the field meant for charging departments. `list_amount` shows the cost at list prices.

**"Will these charges reconcile to the company's invoice?"** They might not. `amount` is the right basis for a chargeback, but it can differ from the invoice.

**"My team worked in this project constantly. The number looks low."** The plan type matters here. On a seat-based Enterprise plan, usage covered by seats is absent from `amount` and from `list_amount` alike.

**"We also tagged some standalone chats with our code. Are they in here?"** They are not. These reports recognize only tags that sit on the project itself, so usage outside any project has no tag value, whatever tag its chat or session has. The totals on the spend by project or tag page in claude.ai do count chat and session tags, and including them in an API report is a separate option.